Three accounts on a cinema chain's showtime assistant send dozens of oddly phrased messages every night, each a new attempt to get Claude to write something unrelated to films. Nobody on the team reads the replies, so nobody knows whether any attempt has worked.

The assistant is meant to be non-promptable, which on Claude Platform means the product enforces limits on what end customers can send, what they can see, or both. Monitoring is one of the guardrails that keep such a limit working. It involves watching for replies that go past the limit, and throttling or blocking people who repeatedly try to get around it.

For the cinema chain, that means watching live replies for content beyond showtimes and bookings, and slowing down or blocking the three accounts that keep probing.